A configuration file contains the ID `capp_011CZkZjLP1cWxj5EtMmdgbq`, and you want to know the name of the Claude Tag Bundle behind it. A Bundle is a named set of access that Claude uses in Slack. Claude Enterprise organizations can look it up with the beta Claude Tag API: in the Python SDK, pass the ID to `client.beta.organization.claude_tag.bundles.retrieve` and read `display_name`.

```python
client = anthropic.Anthropic()

bundle_id = "capp_011CZkZjLP1cWxj5EtMmdgbq"
bundle = client.beta.organization.claude_tag.bundles.retrieve(bundle_id)
print(bundle.display_name)
```